After a developer finishes the Python code for a tool in a Claude API application, Claude still needs a description of that function, and the tool still has to be connected to the chat system. The description is supplied as a JSON schema, which the developer writes next. Integration into the chat system comes after that. The full order is therefore the tool function (the Python function Claude can call), its JSON schema, and then the integration.